**I'm looking at the Sprinto plugin in the Claude marketplace and mostly care about risk work. Which of its tools deal with risks?**

Four tools on the Sprinto plugin's marketplace listing carry risk in their names:

- `action__ADD_BULK_ORG_RISK_ITEMS`
- `action__ADD_CUSTOM_ORG_RISK_ITEM`
- `action__ADD_ORG_RISK_MITIGATING_NOTE`
- `action__APPROVE_RISK_V2`

Going by the names, the first adds organization risk items in bulk, the second adds a custom risk item, the third adds a mitigating note to an organization risk, and the last approves a risk. Managing risks is one of the jobs the listing says Sprinto helps authorized organization users with, next to audits, controls, vendors, people, policies, tasks and evidence.